**We're moving file contents out of the system prompt for preserved thinking. Can all of it just be pasted into a user message, including a notes file the whole team edits?**

Not all of it. Preserved thinking on the Claude API (Claude Fable 5.2, Claude Mythos 5.2 and others) keeps earlier reasoning valid only while nothing already sent changes, so new content arrives as appended messages. Which message type you use depends on trust.

A file that your user expects Claude to follow can go in a user message. The team notes file is different, because other people can edit it. Text the user wouldn't expect Claude to trust, which covers such files and also stored memory, goes only in a `tool_result`, the block that returns a tool's output.